Yesterday the code-review add-on worked. This morning Tomasz hand-edited its small settings file, left a stray trailing comma, and now his Claude Agent SDK session starts without the add-on.

The file he touched is the plugin manifest, `.claude-plugin/plugin.json`, inside the plugin's directory. When a plugin is missing from the `plugins` list of the init message (the system message with subtype `init`), one of the standard checks is to validate this manifest: if the plugin includes one, it needs valid JSON syntax. Tomasz reads the init message's `plugin_errors` field for the reason, removes the comma, and checks the list again in a new session.

This check applies only to plugins that have a manifest. The file is optional, and when it is omitted Claude Code auto-discovers components from the directory layout, such as `skills/`, `agents/`, and `hooks/`.